**Q: I assumed the top users CSV from Claude for Government Analytics would have everybody, but it stops at 100. How do I get the full list, ideally from a script?**

The top users file lists the same users as the on-screen **Top users** table, so the cap of 100 applies to both. What the file adds is each user's ID and account status, alongside the columns shown on screen.

To list more than the top 100 users, use the **Breakdown** tab or the Analytics API. **Breakdown** is in beta, and grouping by **Member** there lists every member with usage. For scripted access, the Analytics API is the way to read usage and estimated cost.